**Does `fork` give me a clean copy? I'm using the message thread helper in Anthropic's Python SDK and need a new system prompt minus the old reasoning.**

It gives you a faithful copy instead. The helper (`client.beta.messages.thread(...)`, for the beta message threads feature, `anthropic` 2.2.0 or later) keeps `thinking` and `redacted_thinking` blocks when it forks, so `fork` can't shed them. Use `params`:

1. Get the helper's `params`.
2. Delete every `thinking` and `redacted_thinking` block from `messages`.
3. Put in the new `system` or `tools` and create a new thread from the result.

This matters because on models such as Claude Opus 5.6 and Claude Sonnet 5.6, a changed `system` or `tools` invalidates those blocks and the create request can return a 400. Without them, the model answers lacking that earlier reasoning.